Amara is designing a study assistant for nursing students. It will pull lecture notes from an outside program, and she keeps searching the standard she adopted for rules on how much of that text to hand to the language model and how to organize it.

She won't find such rules, because the Model Context Protocol (MCP) deals only with the protocol for context exchange. MCP defines how an MCP server, the program that provides context, passes that context to an MCP client, the component that obtains it for the AI application. It does not dictate how the application uses LLMs, nor how it manages the context once received. Amara should use MCP to bring the notes into her assistant, then decide in her own application what to keep and how to present it to the model.